**Java + Claude API: exception imports?**

*Need to handle "not found" separately from "rate limited". Class names and package, please.*

The package is `com.anthropic.errors`, where the Claude API Java SDK keeps its typed exceptions. For your two cases, use `NotFoundException` and `RateLimitException`. `AnthropicServiceException` comes from the same place. These three are examples, and the package contains further exception classes. Here they are around a user profile lookup:

```java
import com.anthropic.errors.AnthropicServiceException;
import com.anthropic.errors.NotFoundException;
import com.anthropic.errors.RateLimitException;

try {
    client.userProfiles().retrieve(id);
} catch (NotFoundException e) {
    // handle not found
} catch (RateLimitException e) {
    // handle rate limiting
} catch (AnthropicServiceException e) {
    // handle a service error
}
```